**Running a paid workshop. Can the Paperform plugin for Claude handle sign-ups and payment in one form?**

Yes, through a skill named `event-registration-with-payment`. The listing for the Paperform plugin in the Claude marketplace says this skill builds an event or workshop registration form that collects attendee details and takes payment. Both jobs sit in the same form. Once the form is built, the skill publishes it after confirmation, so it goes live when you have agreed to publish. A request such as "registration form with payment" is the kind of phrasing the skill is meant for.